# Design note: user profiles for a product that offers ZDR on Claude Platform

This note covers how our service manages user profiles for end customers, meaning the customers to whom we offer zero data retention (ZDR). An eligible end customer gets an eligibility mark on their user profile, set through the `platform-efs-attestation-2026-11-05` beta, and each of their requests carries that profile's ID.

**Profiles are stable.** An end customer's user profile shouldn't change, so we store one ID per end customer and never reuse it for anyone else. When a replacement can't be avoided, the service checks the date of the last one and refuses a second change within any 30-day period. It also follows a fixed order: mark the new profile, and only then begin sending the new ID on requests.

**Claude Opus 5.6 needs a dated check.** For this model, an end customer must be eligible when we first serve them with ZDR on or after February 1, 2027. The service therefore confirms eligibility at that first ZDR request to Claude Opus 5.6 on or after the date.

**Non-promptable offerings are an open question.** End users are people outside our company who use the product. If ours can't direct or prompt the model, we have to classify each offering. The **Platform Zero Data Retention terms** become unnecessary for those offerings once the Anthropic account team confirms that we have only non-promptable ones. In that situation, we also ask the account team how the eligibility check applies, how traffic should be separated, and how many user profiles we need. The profile count and routing for such offerings stay undecided until we have those answers.